A message arrives from the design team at an architecture firm: "You said you lifted the restriction yesterday, but we still can't use the connector." Tomás, the firm's Claude Enterprise administrator, checks his log and sees that his call succeeded.

Nothing went wrong. Tomás had called the Delete Connector Request Block endpoint, `DELETE /v1/organizations/connector_request_blocks/{directory_connector_id}`, in the beta Connectors API for Claude Enterprise organizations. A Connector Request Block is what prevents an organization's members from asking for a given directory connector. Deleting it has a single effect, which is that members can ask again.

Everything else stays as it was. The connector is not enabled by the deletion, and members who were already waiting on it keep waiting. Tomás can tell the designers accurately that requests for the connector are open again and that the connector itself has not been turned on.